When share status changes in a Zoom Video SDK session, the application is given one user, the share helper and an `IZoomVideoSDKShareAction*`. When video or audio status changes, it is given a vector of users together with the video or audio helper. According to the Linux architecture guide in the Zoom plugin for Claude, these notifications come through `IZoomVideoSDKDelegate`, the main event interface, as `onUserShareStatusChanged`, `onUserVideoStatusChanged` and `onUserAudioStatusChanged`.

```cpp
// One user
virtual void onUserShareStatusChanged(IZoomVideoSDKShareHelper*, IZoomVideoSDKUser*, IZoomVideoSDKShareAction*) override { /* Share status changed */ }
// A vector of users
virtual void onUserVideoStatusChanged(IZoomVideoSDKVideoHelper*, IVideoSDKVector<IZoomVideoSDKUser*>*) override { /* Video status changed */ }
```